**Q: Can you give a concrete case where an outdated regulation list would break an AI impact assessment in claude-for-legal?**

A: The `aia-generation` skill in the AI Governance plugin of Anthropic's claude-for-legal repository gives one as a common failure mode. A company's `## Regulatory footprint`, the list of regimes saved during the plugin's cold-start interview, contains the EU AI Act, GDPR and NYC Local Law 144. The use case is a hiring system being deployed into Illinois and Colorado. Because the footprint has no entry for either state, iterating over it silently misses Illinois AIVIA, the new Colorado AI Act deployer obligations, and the BIPA implications of any biometric component. The skill's instruction to Claude in that situation is to re-derive the applicable regimes.